**Q: As an engineer, I care mostly about the hands-on part. What were the workshops at Code with Claude: Extended Tokyo supposed to teach, and where did the material come from?**

Anthropic described the workshops at the 11 June 2026 event as the same hands-on sessions it uses to train its own technical staff, adapted for attendees. The billing listed a sequence of activities: ship a first managed agent, give that agent memory, write evals (evaluations) that move the score, and compose multi-agent systems. Attendees would then put it all to the test in a live agent battle. These were laptops-open sessions from Anthropic's Applied AI team.